Claude Design, Anthropic's product for building visuals from a description, offers fine-grained control over what Claude produces. Users can leave a comment on any element or edit text directly. Claude also creates adjustment sliders, which the user moves to tune spacing and color. Layout controls handle quick visual and aesthetic shifts, including dragging, resizing, and aligning elements directly.